**Set the effort level explicitly to stay at `high`**

The effort level has a different default on each of these models: `high` for Claude Sonnet 5.5 and `medium` for Claude Sonnet 5.6. A request that leaves effort unset drops a level on migration, and the API returns no error about it. Setting `high` explicitly keeps that level on Claude Sonnet 5.6. A matching label is not a matching amount of thinking, however, because a level means different amounts on each model. Test several levels on your own tasks.